**`hillclimb` tests one change at a time**

`hillclimb` searches, run through the Claude API skill to find a cheaper or better configuration, advance in rounds. A round consists of one proposed change and a run of the full evaluation set. Two conditions decide whether the change stays: the number must have moved, and the mechanism predicted for the change must be visible in the usage data. When three consecutive rounds yield nothing, the search stops. It then confirms the winning configuration on fresh runs.